**Q: We want Claude Code to run only on remote hosts or in the cloud, never on the laptops themselves. Do we need to turn off the Claude Desktop Code tab entirely?**

No, you can turn off only the on-device sessions. Set the managed setting `disableDesktopLocalSessions` to the JSON boolean `true`:

```json
{
  "disableDesktopLocalSessions": true
}
```

Code sessions that run on the device are then turned off, while SSH sessions to other hosts and cloud sessions stay available. Users see their computer's entry grayed out in the environment selector with the tooltip **Disabled by your organization**. The key is read from managed settings only and requires Claude Desktop v1.37937.0 or later. If you use server-managed settings, set it both there and in the managed settings on the computer.